Choosing which release of an Agent Skill Claude runs in a Messages request comes down to three kinds of value on the Claude API. The string `latest` selects the newest one, and a version ID such as `skver_01AbCdEfGhIjKlMnOpQrStUv` pins a specific one. The third kind, the catalog version, applies only to Anthropic's pre-built Skills. In Python, asking for the newest `pptx` Skill looks like this:

```python
container = {
    "skills": [{"type": "anthropic", "skill_id": "pptx", "version": "latest"}]
}
```

Whichever value is chosen goes in the Skill reference's `version` field.